`not_found_error` (HTTP 404) on the Compliance API's Security posture endpoint can stem from the `organization_id` or from availability. The ID may not be a UUID, may name no organization or a deleted one, or may name the parent organization, an organization under another parent, or one outside a single-organization key's coverage. Alternatively, the organization is not on Claude Enterprise, Security posture is unavailable to it (as with a Claude Console organization), its Security posture page is turned off, or the endpoint does not serve it. Availability may also have been uncheckable, in which case a later request can succeed.